**I've got a bunch of skills in `~/.claude` from using the Claude Code CLI. Cowork runs on the same machine, so it picks those up automatically, right?**

No. Claude Cowork doesn't read the Claude Code CLI's `~/.claude` directory on your machine. What it loads are the connectors, skills, and plugins that are enabled for your claude.ai account, and it syncs them at session start.

To use a skill or plugin that exists only in `~/.claude`, add it to your account in **Customize** (claude.ai/customize). If your sidebar shows **Plugins** or **Explore** instead of **Customize**, add it there. Because the sync happens when a session starts, add and enable the skill before you begin the session in which you want Cowork to use it.